**If I set `strictKnownMarketplaces` to `[]` as a placeholder, that's the same as leaving it out, and Anthropic's own marketplace still works, right?**

No, the two are opposites. `strictKnownMarketplaces` is Claude Code's managed-only allowlist of plugin marketplace sources. When it's unset, which is the default, users can add any marketplace. An empty array is a complete lockdown:

```json
{
  "strictKnownMarketplaces": []
}
```

That value blocks every marketplace source, including the official Anthropic marketplace. If you haven't decided on a policy yet and want users to stay unrestricted, omit the key. Deploy the empty array only when blocking all marketplaces is what you intend.